**`session_root_dir` and blocking hooks**

`session_root_dir`, in the JSON input of a Claude Code hook, is the absolute path of the directory the session works from. It doesn't show that you approved that directory, because Claude can move the session itself. The field requires Claude Code v2.1.359 or later. A hook, meaning a handler that Claude Code runs automatically at a lifecycle event, that blocks based on this field should also block when the field is absent, as it is on earlier versions.